List, get and run are the three verbs in one plugin's tool names for Playbooks, which a team runs for repeated work: `coeff_list_playbooks`, `coeff_get_playbook` and `coeff_run_playbook`. The task tools follow the same pattern with `coeff_list_tasks`, `coeff_get_task` and `coeff_run_task`. The plugin further provides `coeff_find_send_targets`, `coeff_send`, `coeff_list_conversations`, `coeff_poll` and `coeff_respond`. All eleven appear in the Claude marketplace listing for the data agent Coefficient SuperAgent.